To set up and try out a Claude Managed Agents agent through a visual interface, open the Claude Console, where creating, configuring and testing agents is handled by the Console agent builder. A different question comes up once the agent has run: which actions did it take, and what did it consume? The Claude Console answers that with the session viewer, together with usage totals reported for each session.